FERPA is the example of a data protection given in the ethics lesson of AI Fluency for K-12 Educators, a Claude Academy course. The lesson teaches that protections like it apply to AI tools. The practical rule that follows is to use only district-approved tools for anything involving student information. Educators taking the course are also asked to reflect on one concrete change to how they handle data with AI, and on which tools are actually approved for that work.